A developer builds an inventory assistant for a retail chain. Its agent holds credentials for the stock system and follows a set of permission policies. When a large audit fans out to many helper agents, she wonders whether each helper needs its own setup, and whether helpers escape those policies.

On self-hosted Claude Managed Agents, this fan-out comes from dynamic workflows, a beta feature in which the agent writes a script that starts many agents and combines their results. The agents it starts run as threads of the same session. An agent that the script defines has the tools, credentials, and permission policies of the session's agent.

So those helpers can use the stock system credentials, under the same policies. The script has different access: an interpreter keeps it from reaching credentials, files, and the network.